An agent helping to build a podcast transcription service tries to look up current Claude model details, and its documentation tool call returns an error. The agent announces that it cannot reach the docs and starts guessing.

There is a fallback. The Claude Platform docs MCP server, which offers documentation tools such as `search_docs` and `get_doc`, is the recommended route. When its tools are unavailable, or a call to one fails, a web fetch tool or `curl` can read the pages directly. Docs URLs on platform.claude.com that end in `.md` return Markdown:

```bash
curl https://platform.claude.com/docs/en/about-claude/models/overview.md
```

That command retrieves the Models Overview page as Markdown text. The agent should try the fetch instead of assuming that access is blocked, so the developer can add that rule to the agent's instructions.